**I copied my production Claude request, with streaming and Fast mode on, into a batch and got a validation error. Why?**

Both settings are unsupported in Claude's Message Batches API, and including either one returns a validation error.

`stream: true` fails because batch results come back as a single file, not as a stream. `speed`, the parameter for Fast mode, fails because Fast mode tunes synchronous latency, which doesn't apply to asynchronous batch processing.

Remove `stream: true` and `speed` from each request before adding it to the batch. You then poll for the batch's status and retrieve results once processing has ended for all requests.